The `csp` object inside `_meta.ui` holds an MCP App's content security policy declarations for Claude, as arrays of origins. This `_meta` object declares a single origin of each kind:

```json
{
  "_meta": {
    "ui": {
      "csp": {
        "connectDomains": ["https://api.example.com"],
        "resourceDomains": ["https://cdn.example.com"],
        "frameDomains": ["https://editor.example.com"]
      }
    }
  }
}
```

Each of the three arrays allows a different kind of request: network connections, loaded resources such as scripts and images, and sites embedded in an `<iframe>`. Claude must also allow the framed origins for the connector.